If the organization carrying your customers' traffic on Claude Platform holds several workspaces, you don't have to pick a particular one before making user profile or eligibility list calls. A credential for any of them is accepted. What has to match is the organization, which must be the one the customer traffic runs through. These two kinds of calls together are known as onboarding calls for Enterprise Frontier Safeguards (EFS).